Testing the region, bucket, and credentials of a storage location takes two steps when Zoom Video SDK recordings are being saved to your own Amazon S3 bucket. First click **Manage Storage**; after that, open the **ellipsis** and select **Verify**. The procedure belongs to Bring Your Own Storage (BYOS), and it appears under troubleshooting in the BYOS guide that the partner-built Zoom plugin includes in Anthropic's knowledge-work-plugins repository.